**Q: I've been assuming that skills and plugins get scanned when members install them. We run Claude Enterprise with a customer-managed key. Is that still happening?**

No scan takes place. In a Claude Enterprise organization with customer-managed encryption keys (CMEK), skill and plugin security scanning is off, and you can't turn the setting on. Installation isn't blocked: skills and plugins are installed without a scan.

Claude Security, which is in beta, is unavailable too. Under CMEK it is off regardless of your organization's settings, so changing a setting won't enable it.